**Code review: summarizing Claude API request spans in Python**

The function under review receives `attrs`, a dictionary of attributes from an exported OpenTelemetry `anthropic.messages.create` span for a Messages API request.

```python
def summarize(attrs):
    return {
        "model": attrs["gen_ai.request.model"],
        "input": attrs["gen_ai.usage.input_tokens"],
        "ttfc": attrs["gen_ai.response.time_to_first_chunk"],
        "searches": attrs["web_search_requests"],
    }
```

**`model`:** This is the model that the request named. A model alias or a fallback model makes it differ from the one that served the request, which is in `gen_ai.response.model`. Adding `gen_ai.response.id`, the response's `id`, would also identify the response.

**`input`:** Compaction tokens are left out. `anthropic.usage.compaction.input_tokens` (cache reads and writes included) and `anthropic.usage.compaction.output_tokens` aren't part of the general input and output counts, and they're absent on requests with no compaction.

**`ttfc`:** Non-streaming requests will raise `KeyError`. The attribute is only on a streaming response's spans, where `gen_ai.request.stream` is `true`, and it gives seconds to the first `content_block_delta` event, if the stream has one.

**`searches`:** Remove it. Request spans don't carry server tool usage counts. Count the tool spans that the API emits, one for each use of a server tool.

```python
def summarize(attrs):
    return {
        "model": attrs.get("gen_ai.response.model"),
        "response_id": attrs.get("gen_ai.response.id"),
        "input": attrs.get("gen_ai.usage.input_tokens"),
        "compaction_input": attrs.get("anthropic.usage.compaction.input_tokens", 0),
        "compaction_output": attrs.get("anthropic.usage.compaction.output_tokens", 0),
        "ttfc": attrs.get("gen_ai.response.time_to_first_chunk"),
    }
```